**Remove RBAC Group Member (Claude API, beta)**

Remove RBAC Group Member is the beta Claude API endpoint that removes a User from an RBAC Group in a Claude Enterprise tenant. Its path holds two identifiers, `rbac_group_id` for the group and `user_id` for the User:

```
DELETE /v1/organizations/rbac_groups/{rbac_group_id}/members/{user_id}
```

Membership of a group with source type `"scim"`, one provisioned by an identity provider, cannot be modified via the API, so removal is unavailable there.